**Q: Checking my understanding: if I build a custom harness from anthropics/cwc-long-running-agents, I write the loop myself and my own evaluator decides when the work is finished. Correct?**

That's right. In a custom harness, the loop is run by the repo's primitives together with a loop that you write. The judge of "done" is your `agents/evaluator.md` subagent, running with your prompt. Claude Code's built-in `/goal` command differs on both points: `/goal` itself runs the loop, and a separate fast model checks your completion condition. A custom harness works in Claude Code, headless, or in the Agent SDK, while `/goal` works in interactive Claude Code, with `-p`, and in Remote Control.